**Finding the tokens you are billed for**

Claude API calls are charged per token, where tokens are the pieces of text a model processes. To know precisely how many a call was billed for, look inside the response itself, because the Messages API reports the numbers each time. A response might contain this, meaning 780 tokens in and 41 out:

```json
"usage": {"input_tokens": 780, "output_tokens": 41}
```

The fields `input_tokens` and `output_tokens` sit in the block named `usage`, which accompanies every Messages API response.